**Session thread agent of `type: "inline"`**

`BetaManagedAgentsInlineAgent`, marked by `type: "inline"`, is a shape of the `agent` field on a Managed Agents session thread in the Claude API (beta). It describes an agent that has no Agent resource and therefore no `id` or `version`. The definition is given inline, either in a workflow run's plan or when a session thread is spawned, and it is not saved. Its `name` comes from the definition or is assigned by the server. Its `execution_identity` is the session's execution principal.